# Inline or upload? Choosing a converter for an MCP resource

A resource is data that a Model Context Protocol (MCP) server exposes at a URI. The Anthropic TypeScript SDK gives it two routes into the Claude API. Both are in `@anthropic-ai/sdk/helpers/beta/mcp`, alongside the module's other two converters, `mcpTools` for tools and `mcpMessages` for prompt messages.

Either route starts with a `Client` from `@modelcontextprotocol/sdk`. Once connected, it provides `readResource()`, as well as `getPrompt()` and `listTools()`.

```typescript
import Anthropic from "@anthropic-ai/sdk";
import { mcpResourceToContent, mcpResourceToFile } from "@anthropic-ai/sdk/helpers/beta/mcp";
import { Client } from "@modelcontextprotocol/sdk/client/index.js";
import { StdioClientTransport } from "@modelcontextprotocol/sdk/client/stdio.js";

const anthropic = new Anthropic();
const transport = new StdioClientTransport({ command: "mcp-server", args: [] });
const mcpClient = new Client({ name: "my-client", version: "1.0.0" });
await mcpClient.connect(transport);
```

**Choose `mcpResourceToContent()` when Claude should read the resource within a message.** The converted resource takes a place in the `content` array next to your instruction.

```typescript
const resource = await mcpClient.readResource({ uri: "file:///path/to/doc.txt" });
await anthropic.beta.messages.create({
  model: "claude-opus-5-6",
  max_tokens: 1024,
  messages: [
    {
      role: "user",
      content: [
        mcpResourceToContent(resource),
        { type: "text", text: "Summarize this document" }
      ]
    }
  ]
});
```

This route is selective. If the Claude API doesn't support a value, for instance its MIME type, the converter throws `UnsupportedMCPValueError`.

**Choose `mcpResourceToFile()` when the resource should become an uploaded file.** Its result is passed as `file` to `anthropic.files.upload()`.

```typescript
const fileResource = await mcpClient.readResource({ uri: "file:///path/to/data.json" });
await anthropic.files.upload({ file: mcpResourceToFile(fileResource) });
```

MIME type is no obstacle for this converter, since it accepts any. The two questions that settle the choice are therefore where the data should end up, in a message or in an upload, and whether its type is one that the Claude API supports as content.